Prior guidance taken from the previous quarter's materials and a dated consensus estimates provider such as Bloomberg or FactSet both have to be cited in a quarterly earnings update. So do the dated earnings call transcript, the earnings release (date and URL) and the 10-Q (filing date and EDGAR link). An investor presentation or supplemental materials are cited when they are available. This required list comes from earnings-analysis, a skill in Anthropic's GitHub repository anthropics/financial-services.